An engineering manager doubts that a team already busy with daily duties could also build its own internal platform, and she wants an example with a timeline. Anthropic's Detection Platform Engineering team offers one. It built CLUE, a detection and response platform for security investigations, with Claude Code while still handling its day-to-day work. According to Anthropic, a proof of concept was running in a day, and design documentation, development steps and implementation finished within a week; the platform as a whole was built over several months. The method was largely conversation. "So much of what we built was us talking to Claude Code," recalled Jackie Bow, the team's technical lead, who described it as "both a design partner and collaborator." Anthropic credits the shortened development timeline with freeing the team to do both jobs.